The treasurer of a museum foundation on Claude Enterprise sends its only developer two asks: a one-off CSV of what each exhibition's claude.ai project cost, and a cap on how much each staff member can spend. The developer starts sketching a reporting script, but neither ask needs one.

For totals or a CSV file without code, the treasurer can open the spend by project or tag page in claude.ai admin settings, at claude.ai/admin-settings/usage/projects. It covers only the periods that the page offers.

For the cap, the right tool is the Spend Limits API, which sets a spend limit on each member.

The Usage and Cost Analytics API's reports by project and project tag (beta, header `analytics-usage-cost-2026-08-24`) suit other jobs, such as loading each project's usage and cost into the foundation's own systems.